Refactoring an HTTP client broke the storage setup for a film studio's shot-list assistant. Some calls now return errors, and the two that link and unlink the bucket complain that `inference_data_privacy` isn't a valid field.

That split suggests the refactor dropped the beta header. Admin API requests that set up External Storage, a customer's own bucket in Enterprise Frontier Safeguards (EFS, in beta), return an error unless these hold:

- The organization has access to EFS.
- The request sends the beta header.
- An access token, if one is used, has the `org:admin` scope.

Attach and detach requests are the special case: without the header, they return the different error about `inference_data_privacy`. The developer restores the header in the shared client first. If the field error appears with both access and the header in place, the Anthropic account team is the contact.